**If a message only references an uploaded file, how does the model ever see it?** *I figured I'd have to pull the bytes myself and inline them.*

Your client doesn't have to do that. On a self-hosted Claude Managed Agents server with the Files API turned on (it's in preview and needs a file store), the server handles it. When a message uses an uploaded file in an `image` block or a `document` block, the server adds that file to the model requests it makes for the session. Your job is to upload once and refer to the file by its ID. Pulling the bytes back wouldn't work anyway, since clients can't download a file that was uploaded.